**Are changes to an agent session's attached resources logged separately?**

*We run lots of agent sessions on the API platform. If something gets attached to a session or taken off it, does that just show up as "session updated" in the Compliance API?*

Attached resources have activity types of their own in the feed at `GET /v1/compliance/activities`. Attaching a resource to an agent session is `platform_agent_session_resource_added`, updating one is `platform_agent_session_resource_updated`, and removing one is `platform_agent_session_resource_deleted`.

The session itself is tracked by `platform_agent_session_created`, `platform_agent_session_updated`, `platform_agent_session_archived` and `platform_agent_session_deleted`. When a thread inside a session is archived, the type is `platform_agent_session_thread_archived`. For a full picture of session activity, list all eight values in the `activity_types[]` query parameter.